**Q: I worked hard to trim my classifier prompt to about 3,900 tokens for Claude Haiku 4.5, and it runs all day long. Should I keep trimming to cut costs?**

A: Consider going the other way. Claude Haiku 4.5 caches a prompt only once it reaches 4,096 tokens, so at 3,900 the Claude API skips prompt caching and each call pays the regular input price for the whole thing. Growing the prompt enough to reach the minimum makes it cacheable, and since a cache read is far cheaper than uncached input, the longer version can cost less in total.

This applies when the prompt is reused often and misses the model's minimum only slightly. After the change, look at `cache_read_input_tokens` in the response usage to confirm that reads are happening.